A marketing lead at a small skincare brand has always made talking-avatar ads by generating speech, cloning a voice and syncing lips afterwards. Her boss asks why the team should change methods. The QuickDesign skill's UGC (user-generated-content style) video pipeline, at `quickdesign/skills/quickdesign/pipelines/ugc-video.md` in the anthropics/claude-plugins-community GitHub repository, makes the case. It argues that several Seedance 2.0 reference-to-video (R2V) calls, joined into one video, beat legacy text-to-speech (TTS) plus lipsync chains on five counts. Each segment gets native audio. Segment 1's audio, passed as a reference, keeps one voice throughout. A three-act promo of about 36 seconds costs roughly 1450 to 1500 credits. Later segments render in parallel, for about 6-8 minutes of total wall time. Finally, angle changes look like deliberate cinematography. These are the pipeline document's own claims and estimates.